**Moving existing batch code to the beta namespace**

*We have working PHP for Claude message batches and now need to supply betas. How much gets rewritten, and is `betas:` something only `create()` accepts?*

Very little changes. In the Claude PHP SDK, `$client->beta->messages->batches` has the same names as `$client->messages->batches`, so you insert `->beta` after `$client` and keep the method and property names you already use. The beta version takes a `betas:` argument in two places: `create()` and `resultsStream()`.

```php
$batch = $client->beta->messages->batches->create(requests: $requests, betas: $betas);

foreach ($client->beta->messages->batches->resultsStream($batch->id, betas: $betas) as $entry) {
    echo $entry->customID, "\n";
}
```

`$requests` is your array of `customID` and `params` entries, and `$betas` holds the betas you need. Between the two calls, poll `retrieve($batch->id)` until `processingStatus === 'ended'`.